The operations lead at a small software agency is bringing a new contractor onto the team's hosting account. He realizes that he mistyped the contractor's details on the first invitation, so he wants to see what is pending, withdraw the wrong one and send another.

The agency keeps its MCP servers in Manufact, and the Manufact plugin in the Claude marketplace manages them. Besides its deployment and server tools, the plugin has five tools for organizations: `list_organizations`, `get_organization_stats`, `invite_org_member`, `list_org_invitations` and `cancel_org_invitation`.

Three of these line up by name with his steps. `list_org_invitations` is for seeing invitations, `cancel_org_invitation` is for withdrawing the mistaken one, and `invite_org_member` is for inviting the contractor again. The remaining two, `list_organizations` and `get_organization_stats`, concern the organizations themselves and their statistics. The plugin is added from its marketplace page with "Add to Claude".